**A slower launch script needs a longer shutdown**

The script that boots virtual machines for Tomasz's game studio is slow, so he raised its time limit to 120 seconds. That script is the `spawn-runner` hook of the orchestrator for Claude Code self-hosted environments (public beta, Team and Enterprise plans), and the limit is `--hook-timeout`. His shutdown numbers still assume the defaults.

After a change to `--hook-timeout`, two values scale with it:

* `--shutdown-drain-sec` (Claude Code v2.1.299 or later), the time running hooks get after `SIGTERM`, should be at least `--hook-timeout` plus 10 seconds. A hook that started right before the signal can then still finish. Tomasz needs 130.
* The process supervisor's stop timeout should be at least `--shutdown-drain-sec` plus 15 seconds, so he sets `TimeoutStopSec=145` under systemd.

The orchestrator logs the stop-timeout figure at startup, on the line containing `shutdown drain:`.